A description, a label, a target and a `suspicious` key can be supplied as structured data for a variant in a `/claude-api build-eval` eval of a Claude app. The target takes one of four values, as the shape shows:

```
{"description", "label", "target": "system_prompt"|"skill"|"tools"|"code", "suspicious"}
```

Providing this data is not required, because the report uses the first line of `change.md` (the variant's explanation of its change) in its absence. The file that carries it is `summary.json`.